**Q: I figure I can add the Lens Studio extension to Claude first and open Lens Studio whenever I get around to building something. That order is fine, right?**

No, the order should be reversed. The Claude marketplace listing for the Lens Studio extension marks this as important: "Launch Lens Studio 5.15 or later before installing this extension." The reason given is that the extension requires an active Lens Studio session to connect properly. Check that your version is at least 5.15, start Lens Studio, and only then install the extension. The setup instructions also say to have Lens Studio open when you use it.